**Q: So Claude Code fixed a bug in one cell of my Jupyter notebook, great, but the output that used to sit under that cell has vanished. Did it break something?**

Nothing is broken. Claude Code edits notebooks with its NotebookEdit tool, and when that tool replaces a code cell, the cell's execution count and its saved outputs are cleared in the file. The new source is in place, with no stored result beneath it.

To get the output back, re-run the edited cell. Also re-run any cells that use the functions or variables it defines. For example, if the replaced cell defines a helper function that three later cells call, run the edited cell and those three as well.